# Three Example Skills Compared: DOCX, `brand-guidelines` and `frontend-design`

Skills are custom instructions, kept in a SKILL.md file, that extend Claude's capabilities for specific tasks. Anthropic's article "How to create Skills: Key steps, limitations, and examples", dated November 19, 2025, presents example skills that supply different kinds of help.

**The DOCX skill supplies routing.** According to the article, its strength lies in a clear decision tree that sends Claude to the right workflow for the type of task. It also uses progressive disclosure, meaning that the main file stays lean and detailed implementation files are referenced only when needed. Concrete good and bad examples show how to implement complex patterns such as tracked changes.

**The `brand-guidelines` skill supplies exact values.** This second example applies Anthropic's official brand colors and typography to any artifact that may benefit from Anthropic's look-and-feel. Its description says to use it "when brand colors or style guidelines, visual formatting, or company design standards apply." The article credits it with precise, actionable information that Claude doesn't inherently have, namely exact hex codes, font names and size thresholds, and with a description that states both what the skill does and when to trigger it.

**The `frontend-design` skill supplies a creative standard.** The third example guides the creation of distinctive, production-grade frontend interfaces that avoid generic "AI slop" aesthetics. Its description sets the trigger as a user request to build web components, pages or applications. Claude is told to implement real working code, giving exceptional attention to aesthetic details and creative choices.

The two visual skills differ in how much they fix in advance: `brand-guidelines` names specific colors and fonts to apply, while `frontend-design` asks for distinctive creative choices.